**`forceLoginOrgUUID` on Windows: use REG_SZ for multiple organizations**

On Windows, the `forceLoginOrgUUID` policy key limits Claude Desktop logins to the organizations it lists. To list several, a Team or Enterprise plan administrator creates it as a string value (REG_SZ) whose data is the JSON array of UUIDs. A multi-string value (REG_MULTI_SZ) must not be used.

```powershell
New-ItemProperty -Path 'HKLM:\SOFTWARE\Policies\Claude' -Name forceLoginOrgUUID -PropertyType String -Value '["<uuid-1>","<uuid-2>"]' -Force
```

Quit and reopen Claude Desktop afterward, since the app reads the key at launch.